Printed text that suddenly stops, with no error raised, can mean that a safety classifier declined a streamed Claude Messages API response. The signal arrives only at the end: `stop_reason` equals `"refusal"`. The accompanying `category` and `explanation`, either of which may be `null`, sit inside `stop_details`, and the event that delivers them is `message_delta`. This Python SDK example checks the final message and removes the declined turn:

```python
client = anthropic.Anthropic()
messages = [{"role": "user", "content": "How do I prevent buffer overflows in C?"}]

with client.messages.stream(
    model="claude-opus-5-6",
    max_tokens=1024,
    messages=messages,
) as stream:
    for text in stream.text_stream:
        print(text, end="", flush=True)
    response = stream.get_final_message()

if response.stop_reason == "refusal":
    messages.pop()
    print("\n[This response was stopped. Try rephrasing your message.]")
```